A data engineer has several helper agents running in the background of a Claude Code session. She wants to cancel the request she just typed without losing their work, and later she wants to stop them all at once.

Claude Code 2.1.47 separated these two actions. Since that release, pressing ESC cancels the main thread, and background agents continue running. To kill all background agents, she presses `ctrl+f`, which replaced the earlier method of double-pressing ESC. The changelog describes the change as giving more control over agent lifecycle.

The same release simplified how she moves between teammates in multi-agent work. Navigation had used both Shift+Up and Shift+Down; 2.1.47 reduced it to Shift+Down alone, with wrapping.